SEP-2575, titled "Make MCP Stateless" (created 2025-06-18, status Final), makes the Model Context Protocol (MCP) stateless "by default" and stops short of calling it fully stateless. The qualifier exists because of SSE (Server-Sent Events) streams: depending on how "request" is interpreted, both client-initiated and server-initiated streams tend to hold multiple requests within one stream's context. Each such stream is confined to a single HTTP request and is optional, so its complexity is bounded and taken on only when a situation requires it. The SEP is a historical record, and the current MCP specification holds the authoritative requirements.